Anthropic's `bar-prep-questions` skill, part of the Law Student plugin in the claude-for-legal GitHub repository, treats professional responsibility as an area where the tested rules depend on the exam. It notes that the MPRE exam tests the ABA Model Rules, whereas California tests the California Rules of Professional Conduct. According to the skill, the California rules diverge on three topics: confidentiality, conflicts and fees.